An engineer on a farm-equipment rental platform is deciding which customer columns to pass to Anthropic. For farms with no location on file, the draft fills in the platform's home country.

The destination is a user profile, created through the Claude API with `POST /v1/user_profiles`. `access_type`, `name` and `metadata` sit at the top level. The `external_user_details` object holds `entity_type`, `country`, `reference_id`, `onboarded_at`, `account_status`, `name_hash` and `email_hash`.

The fallback is wrong twice. `country` means the end customer's country, not yours. And a value in `external_user_details` can be replaced later but never cleared, so an unknown value should be omitted instead of filled with a placeholder. For a farm whose country is known, the Python SDK call is:

```python
client = anthropic.Anthropic()

profile = client.user_profiles.create(
    external_user_details={"reference_id": "farm-0912", "country": "US"},
)
```

For the other farms, `country` stays out of the dictionary.